"One claim per link" is a rule in the asset-comps writing style guide (`asset-comps/references/04-writing-style.md`) of Anthropic's anthropics/life-sciences repository. Under it, each number, date or status carries the link of the document that states it, and the linked words say no more than that document does. A sentence that combines facts from several sources links each fact separately. The writer's own inference or calculation is presented as the writer's own, with wording such as "this implies…" or "by our arithmetic…", and it sits outside the link and not straight after it.